Some Claude Code tasks are large or costly to get wrong: a refactor across much of a codebase, a difficult debugging problem, a decision about architecture, or any change with high stakes. For these, type `/model` and select Opus. The opposite case is worth avoiding, since a one-word typo fix does not need Opus and running it there only wastes compute.